**Roughly $5 to $25 per review, or normal usage**

About $5 to $25 per review is the typical price of Claude Code's cloud review once free runs are used up. It bills against usage credits, which must be enabled, rather than the plan's included usage. Free runs are a one-time set of three on Pro, Max, and Ultra; Team and Enterprise get none, and the organization is billed. This pricing, which may change during the research preview, applies to ultrareview, run as `/code-review ultra`. A review that simply counts toward normal usage is the local `/code-review`.